**Will this schema work with Claude?**

Suppose a team takes a schema from an OpenAPI spec and plans to send it to `claude-opus-5-6` so that Claude's response follows it, using the stable structured outputs feature. Before sending it, the team removes keywords outside JSON Schema, such as OpenAPI's `nullable`, sets `additionalProperties` to `false` on every object, and strips unsupported features, since those produce a 400 error. Knowing which features count as supported is one question. How property order is treated, how complex a schema may get, and how it is compiled are three more. Claude Platform answers all four in its structured outputs schema rules.